A makeup artist once tried an automated reply bot on her Instagram and followers messaged asking whether she had been hacked. She wonders whether the problem was her setup or the technology. ChatPlace, a startup that builds AI tools for solo Instagram creators, ran into the same wall. According to Anthropic's case study of the company, its team identified voice as the first way AI was failing creators. Early experiments with models other than Claude produced responses that audiences immediately read as robotic, and once that happened, the creator's trust with paying customers and followers eroded. The team concluded that generic chatbot text was worse than no chatbot at all. Conversational authenticity was one of the three capabilities on which ChatPlace chose Claude.